**I SSH into a headless box to do my work. Does that rule out the `ant` CLI, given that its login wants to open a browser?**

It doesn't. `ant auth login` is the browser-based OAuth flow against the Claude Console, but it is only one way to authenticate `ant`, the Claude API's command-line tool. For a host without a browser, or whenever you prefer a different method, the CLI has other authentication options. They include:

- Workload Identity Federation
- an API key
- Google Cloud credentials, for Claude Models on Google Cloud (Anthropic managed)

The Google Cloud credentials apply to that Google Cloud offering specifically.